An engineering manager finds that colleagues who have never written software keep sending her working demos, and her team's review queue grows each week. etoro, the social trading and investing company, hit the same bottleneck early, according to Anthropic's case study. After founder and CEO Yoni Assia began running his own fleet of Claude agents in January, non-developers using the same agents were shipping working prototypes faster than the engineering team could review them. The hard part had shifted: it was now turning those ideas into reviewed, compliant product at the pace etoro's 2026 plan required. The process etoro describes for getting code in has human review for merges, automated code review that checks each pull request for gaps against the spec, and a gated lane for agent changes so nothing takes effect without approval.